**Q: New to Datadog admin work. What do I need to generate on the Datadog side before connecting it to Claude Tag?**

You need two keys, both under one Datadog service account: an API key and an Application key. The Application key is the one that carries the read scopes, so limit it to read-only roles. Claude Tag's connect form will let you skip the Application key, but Claude can't read metrics, monitors, or dashboards without it, so create both. Datadog's own guide to creating these keys is at https://docs.datadoghq.com/account_management/api-app-keys/.